Mei, a data analyst building her first unattended agent, wants it to have information that lasts from one morning to the next. She is looking for a working example of how to hand it that storage and say what it may do there.

The daily-brief quickstart in the `anthropics/claude-quickstarts` repository, a Claude Managed Agents scheduled deployment, attaches its memory stores under `resources` in `agents/daily-brief/deployment.md`:

```yaml
resources:
  - path: ./memory_store_preferences.yaml
    access: read_only
    instructions: The reader's preferences. Re-read them every run. Never write here.
  - path: ./memory_store_state.yaml
    access: read_write
    instructions: Your state. Bookmarks, ledger, notes, proposals, and run records.
```

Each entry has three fields. The `path` points to the store's YAML file. The `access` level is `read_only` or `read_write`. The `instructions` tell the agent what the store is for. With this shape, the quickstart keeps the reader's preferences uneditable while letting the agent update its own state.